**We're splitting duties with a customer before signing. For EFS on Bedrock, which side handles Safety Cases, and what does the job involve?**

The job follows the bucket: whoever holds it should respond, whether that's your platform or the end customer. Under Enterprise Frontier Safeguards (EFS) on Amazon Bedrock, a Safety Case is raised when automated review finds possible misuse. A Case file listing the flagged transcripts appears in the bucket under `review-cases/`.

The bucket holder should read those transcripts, investigate the Case, and save a response to `review-responses/CASE_ID.json`, substituting the Case's ID for `CASE_ID`. The deadline is 7 calendar days from the Case's arrival, so weekends count. Settle the question of who holds the bucket knowing that the review work comes with it.